**Fixing a name or host after saving**

A credential for Claude in Slack that was saved with the wrong name or host can be corrected later. On the Claude Tag connector's page, each credential has a row in **Access from**, and that row's **⋮** menu contains **Edit**. Look for a field labeled **Allowed hosts** to adjust where the credential may be sent; it appears only where host changes are permitted. The window that opens is the **Edit connection** dialog.